**Checking what Claude Tag remembers and what it has scheduled**

Team members who want Claude Tag to remember something for a Slack channel, or to take on a piece of standing work, tell it so in that channel; there is no settings page for creating either one. An Owner who wants to inspect the results has two places to look. The Scheduled work tab of the Activity page shows routines. The ⋯ menu on the page for a workspace or a channel leads to the memory files.